A greenhouse sensor app streams Claude's replies, and its developer expected script output to trickle in line by line like chat text. Instead the stream goes quiet for a while, which looked like a dropped connection.

With the Claude API's code execution tool and `"stream": true`, that pause is the command running. The result does not come as deltas. Each result block is delivered complete in one `content_block_start` event:

```sse
event: content_block_start
data: {"type": "content_block_start", "index": 2, "content_block": {"type": "bash_code_execution_tool_result", "tool_use_id": "srvtoolu_xyz789", "content": {"type": "bash_code_execution_result", "stdout": "   A  B  C\n0  1  2  3\n1  4  5  6", "stderr": "", "return_code": 0, "content": []}}}
```

The app matches `tool_use_id` to the `id` of the earlier `server_tool_use` block, then reads `stdout`, `stderr`, `return_code` (0 for success) and `content` straight from this event. Showing a "working" indicator during the pause covers the gap.